**Q: My understanding is that a native Win32 app can call the Zoom Video SDK directly, while .NET desktop apps need a wrapper in between. Do I have that right?**

Yes. The Zoom plugin's video-sdk/windows skill lays out three UI integration options for the Zoom Video SDK on Windows, which is a C++ library:

- **Win32 native C++:** the app uses the SDK directly with the Canvas API, where the SDK does the rendering.
- **WinForms (.NET):** the app goes through a C++/CLI wrapper and uses Raw Data, meaning it receives the frames itself.
- **WPF (.NET):** the app also uses a C++/CLI wrapper, this time with BitmapSource.

All three are documented in the skill's `examples/dotnet-winforms/README.md`.